A workplace technology manager recently rolled out Cowork and wants to know which connected tools people use there, leaving out activity from chat and coding sessions.

A `product` filter on the Claude API's beta Get Connector Usage endpoint limits results to one product surface:

```
GET /v1/organizations/analytics/connectors?date=2026-06-08&filter[]=product:cowork
```

The value must be one of `chat_cowork_unified`, `chat`, `claude_code`, `cowork` or `office_agent`. The first has a condition: `chat_cowork_unified` is accepted only where Chat and Cowork unified is available. To include two surfaces, she repeats the parameter, for example `filter[]=product:chat&filter[]=product:cowork`, which is treated as OR. With a `product` filter in the request, sending `order_by=connector_name`, or `order` without `order_by`, returns 400. The endpoint is open to Claude Enterprise organizations using an API key with the `read:analytics` scope.